# Troubleshooting Claude Code setup: what each workflow needs first

These entries cover setup problems that come up with Claude Code, Anthropic's coding agent.

## I can't get a pull request review going

Check whether the GitHub CLI is authenticated, since the `/pr` command for reviewing or summarizing pull requests depends on it. A single run of the login command is enough:

```
gh auth login
```

After that, give `/pr` the URL of the pull request and ask your question:

```
> /pr https://github.com/example/api/pull/4471
> is the error handling solid?
```

## Claude Code isn't working from my tickets

Check whether the issue tracker is connected via MCP, the open standard that this integration uses. The connection is configured one time in `.mcp.json`. Once it is in place, a single conversation can cover reading a ticket, implementing the fix and validating it, with no switching between tools.

## I just created a skill and wonder whether to restart

A restart is unnecessary. A skill is a reusable multi-step prompt, and when Claude Code writes one to `.claude/skills/ship/SKILL.md`, the `/ship` command is available immediately.

## A teammate wants my `/ship` command

The skill is shared with anyone who clones the repository, so the `SKILL.md` file under `.claude/skills/ship/` is what carries the command to teammates.

## Our internal notes don't match what we see

Claude Code ships frequently. Compare the version-specific details in your notes with the documentation at code.claude.com/docs, and repeat that check before you distribute such notes inside your organization.